"Who gets to run this one?" is the question a developer on a school timetabling product asks about each tool. Some should be called by Claude itself, and others by scripts that Claude runs in a sandbox. So far the rules exist only as sentences in the prompt.

The Claude API expresses them with `allowed_callers`, an array on a tool definition that restricts which callers can call the tool. It is used for programmatic tool calling, where code inside a code execution sandbox calls tools. This property on the custom room-availability tool permits both routes:

```json
"allowed_callers": ["direct", "code_execution_20260120"]
```

The property is available on all tools except `mcp_toolset` and the wait tool. On `computer_toolset_20260801` and `browser_toolset_20260801`, only `["direct"]` is accepted, and listing a code execution caller there is rejected with an `invalid_request_error`.